The workspace picker in the Claude Console sidebar sets which workspace you are working in, and that matters for MCP tunnels on Claude Platform (in research preview), which route traffic to MCP servers in a private network. Tunnels are workspace-scoped: a new one goes to whichever workspace is selected when it is created. Archiving follows the same logic. Pick the workspace that holds the tunnel first, then open the tunnel's row menu on the MCP tunnels page and select **Archive**, which is permanent.